# A Note to a New Teammate About the Two Google Cloud Offerings

Welcome aboard. Before you pick up the long-conversation work, learn to tell apart two products with nearly the same name, because threshold compaction reaches them through different APIs. Threshold compaction is the beta feature that replaces older context with a summary when a conversation grows to a token threshold.

**Claude Models on Google Cloud (Google managed)** lists the feature for the Messages API alone, in beta. You opt in per request with a `compact_20260112` edit in `context_management.edits`.

**Claude Models on Google Cloud (Anthropic managed)** lists the Messages API and also Managed Agents, both in beta. In Managed Agents, compaction is always on and fits the session's conversation history into the context window.

The same Messages-only pattern holds for Microsoft Foundry, whether hosted on Anthropic or on Azure.

The feature has one required beta header, `compact-2026-01-12`. It is listed against the Messages API and against no other API.

For the Google-managed offering, these are the supported models, and Microsoft Foundry (hosted on Anthropic) has the very same set:

| Family | Versions |
| --- | --- |
| Claude Fable | 5.2, 5.1, 5 |
| Claude Mythos | 5.2, 5.1, 5 |
| Claude Opus | 5.6, 5.5, 5, 4.8, 4.7, 4.6 |
| Claude Sonnet | 5.6, 5.5, 5, 4.6 |
| Claude Haiku | 5.5 |

Two names that you will see elsewhere are missing from that table. Claude Mythos Preview and Claude Haiku 4.5 have no threshold compaction listing on the Google-managed offering or on either Foundry variant. Claude Haiku 4.5 does appear on the Anthropic-managed offering, but only under Managed Agents.